**Got an `agent.custom_tool_use` event in Python. What exactly do I send back, and which ID ties it to the call?**

Send a `user.custom_tool_result` event whose `custom_tool_use_id` is the `id` of the `agent.custom_tool_use` event you received. In Claude Managed Agents (beta, header `managed-agents-2026-04-01`), the tool's arguments are in the event's `input`, so you can unpack them into your function:

```python
def get_weather(city: str) -> str:
    return f"{city}: 18°C, clear"

# event is an agent.custom_tool_use event from the session stream
result = get_weather(**event.input)
client.beta.sessions.events.send(
    session.id,
    events=[
        {
            "type": "user.custom_tool_result",
            "custom_tool_use_id": event.id,
            "content": [{"type": "text", "text": result}],
        }
    ],
)
```

Here `session` is the object returned by `client.beta.sessions.create(...)`. The function's output travels as a text block inside the `content` list.